Each morning a cell culture scientist counts cells in his flasks, and he wants those counts stored in a standard JSON layout with the right field names.

The Allotrope Simple Model (ASM), a JSON-based standard for laboratory instrument data, has a schema for this technique. The ASM schema overview in the instrument-data-to-allotrope skill of Anthropic's bio-research plugin gives it as `cell-counting/REC/2024/09/cell-counting.schema.json`. Its key fields are `viable-cell-density`, in cells/mL; `viability`, as a percentage; `total-cell-count`; `dead-cell-count`; and `cell-diameter-distribution-datum`. The overview shows the first two written as values with units:

```json
{ "viable-cell-density": {"value": 2.5e6, "unit": "(cell/mL)"} },
{ "viability": {"value": 95.2, "unit": "%"} }
```

The scientist maps his counter's density and viability readings onto these two fields.